**Tracking leave deadlines from the first day**

When an employee goes on leave, an employment counsel may want the designation, certification and exhaustion clocks watched from day one. Anthropic's claude-for-legal repository on GitHub covers this case in its Employment Counsel plugin (employment-legal), which handles in-house employment law workflows. The user supplies just enough detail for deadline tracking to begin, and that leave becomes a new entry in the plugin's leave register for the tracker to follow. The skill that creates the entry is called `log-leave`.